A developer who wants 720p or 1080p video from a Zoom web SDK has five things to attend to: the size of the video container, reacting when the window is resized, whether SharedArrayBuffer is supported, how many HD streams run concurrently, and keeping the aspect ratio at 16:9. Together these make up the best practices in the HD video resolution guide of the partner-built Zoom plugin for Claude.